Arm 2's join links what was dropped to what it cost. In the three-arm protocol for Claude API preserved-thinking migrations, the unfixed harness runs with `drop_block` on a model such as Claude Fable 5.2, and each response's `input_transformations` entries show which `thinking` blocks were discarded after a history edit. Matching those records to every conversation's eval score and token usage answers two questions about the conversations that lost reasoning: whether they scored worse or consumed more tokens, and how big the gap is.